A service that copies Claude Mythos 5.2 transcripts from one account and resumes them under a second, unlinked account cannot reuse the reasoning stored in those transcripts. Claude Fable 5.2 transcripts face the same limit. For both models, a thinking block only works for its originating account and for accounts linked to it. The Claude API, and Google Cloud Vertex AI where it offers the models, label such cross-account use `organization_binding_mismatch`.